**Zero data retention eligibility does not imply HIPAA eligibility**

Being eligible for zero data retention (ZDR) and being eligible for HIPAA are distinct statuses on Claude Platform, and a feature can hold the first without the second. The advisor tool is such a case. This beta tool, through which a faster executor model gets strategic guidance from an advisor model, qualifies for ZDR (with restrictions on Covered Models) yet lacks HIPAA eligibility.